**Can my wrapper forward every auth argument to `Anthropic(...)` in Python?**

*Most of them are `None` at runtime. I also catch `TypeError` for conflicts.*

Forwarding `None` is fine, since it doesn't count as a credential. In the Python `anthropic` SDK v2, the credential is one of `api_key`, `auth_token`, `credentials`, `config`, or `profile`. Two or more real values in the constructor, or in a single `copy()` or `with_options()` call, raise `ValueError`:

```python
client = Anthropic(api_key=key, auth_token=token)  # raises ValueError
```

Update your handler accordingly. v1 raised `TypeError`, and only when two of `credentials`, `config`, and `profile` were given. Platform clients keep their own rules: `AnthropicAWS` accepts `auth_token` next to `api_key` without an error and sends the key.